On the afternoon of November 6, 2026, an operations lead on the US East Coast notices two oddities in her Claude for Government dashboard. Today's row is missing, and the days don't start at her local midnight, although she sends a `-05:00` offset.

Both follow from how the Analytics API (beta) handles time. Daily rows (`time_bucket_width=1d`) run from midnight to midnight UTC, whatever offset is sent. The API also rounds both ends of the range down: to midnight UTC for daily rows, and to the hour otherwise. Her `ending_at` of `2026-11-06T15:30:00-05:00` therefore becomes `2026-11-06T00:00:00Z`, and since the end is not included, today falls outside the range.

To include today in daily rows, she sets `ending_at` to tomorrow's date at `00:00:00Z`:

```
ending_at=2026-11-07T00:00:00Z
```